Two days before shipping, Tomasz, a release manager for a travel app, learns that the support-chat code was copied from an older project. He asks whether the method names can still be trusted.

They need checking. The Contact Center iOS runbook in the partner-built Zoom plugin (anthropics/knowledge-work-plugins) warns that Zoom SDK and API names can drift by version. It says to validate current names against the docs or raw docs before release. The places it lists for Zoom Contact Center on iOS are:

```
https://developers.zoom.us/docs/contact-center/ios/
https://marketplacefront.zoom.us/sdk/contact/ios/index.html
raw-docs/developers.zoom.us/docs/contact-center/ios/
raw-docs/marketplacefront.zoom.us/sdk/contact/ios/
```

A second, related check applies whenever the team moves to another SDK version. Before upgrades, the runbook says to re-check the release notes for renamed or deprecated methods. Tomasz adds the name validation to his release checklist and the release-notes review to his upgrade checklist.